`Anthropic\Bedrock\MantleClient`, `Anthropic\Vertex\Client` and `Anthropic\Foundry\Client` are the three cloud platform clients in the official Anthropic PHP SDK. They connect to Claude on Amazon Bedrock, Google Vertex AI and Microsoft Foundry respectively. `MantleClient` is constructed with `new`, while the Vertex AI and Foundry clients have private constructors and are built with `fromEnvironment`.

```php
use Anthropic\Bedrock\MantleClient; // Amazon Bedrock
use Anthropic\Vertex;               // Vertex\Client, Google Vertex AI
use Anthropic\Foundry;              // Foundry\Client, Microsoft Foundry
```